`max_tokens` can stop a Claude API response partway through a thinking block, the block holding Claude's reasoning. Such a truncated block is accepted in a later request when a `user` message comes after it. That condition matters, because a request ending with a thinking block gets a 400 error. A second tolerated case concerns empty thinking blocks: text that an application adds to one is ignored.